Grading assignments, preparing lesson content and writing progress reports are three jobs that take up a UK teacher's time. One platform that takes them on is Dolly, made by a small UK-focused education company of the same name. Running on Claude in Amazon Bedrock, it marks assignments instantly, produces lesson material backed by research and writes detailed reports on each student's progress.